Once a Claude Tag token has been verified, an operator still has to decide which principal, or identity in its own system, the caller corresponds to. The preferred answer is to match the token subject exactly. An operator may optionally map the whole organization by subject prefix, and a `slack_channel_id`-based mapping is demonstrated as an alternative. All three are driven by a config file in the sample gateway published as `anthropics/claude-tag-wif-gateway-sample`.